Because a shared link lets other people read the conversation, some Claude Code sessions are blocked from sharing: they may contain material that recipients shouldn't see. Repeating the attempt on such a cloud or Remote Control session won't change the outcome. You can recognize this case when the share fails with a message along the lines of "This session can't be shared."